An archiving script at a newspaper copies the revision history of its research agent every night. Its author, Hana, made the loop run a fixed five times because she didn't know how to tell when the history had ended. The agent is a Claude Managed Agents agent on Amazon Bedrock.

The beta List Agent Versions endpoint for Amazon Bedrock (`GET /anthropic/v1/agents/{agent_id}/versions`) signals the end itself. Its response has a `next_page` field, an opaque cursor for the next page, which matches this pattern:

```
^page_[A-Za-z0-9_-]+$
```

While `next_page` holds a string, Hana passes it as the `page` query parameter and requests again. When no results remain, `next_page` is either null or omitted from the response. Her stop condition has to cover both cases, since checking only for null would miss the absent field.